Lens adapters, battery grips, ND filters, sandbags, gimbal weights: the list of things a camera rental shop's Claude-powered gear assistant fumbles is long and shallow. Its developer wants to know whether she may write up all of them in a single pass.

Eval hill-climbing allows this as a one-shot breadth pass, provided that categorizing the remaining failures shows two things. First, around a dozen dimensions (topics, in this app) each contribute <=2 failures. Second, none of them has coverage in the artifact being tuned, here the assistant's gear reference file.

When both hold, she drafts minimal coverage for every uncovered dimension in parallel and applies it all at once. If the reference file already describes gimbal weights and the assistant did not reach that text, the failure is structural, and the remedy is to reorganize the file instead of adding more content.